A contributor to the Anthropic SDK for TypeScript is adding an import path whose code can run only on Node, and he needs to know what happens when it ends up in a browser build. The anthropic-sdk-typescript repository uses hand-written browser shims, stand-ins for such code. Every value export of a shim throws this message, with the export's name filled in:

```
<exportName> requires Node.js or a Node-compatible runtime
```

The repository's CLAUDE.md lists what a new Node-only subpath needs. It gets an entry in the `browser` field and another entry in the hardcoded list in `scripts/utils/postprocess-files.cjs`. It also needs parity tests, both at runtime and at the type level. An existing example for him to follow is `tests/tools/node-browser-stub.test.ts`.